**I assumed adding a tool to the end of `tools` was harmless, since appending messages is. How do I give Claude a new tool partway through without failing the preserved-thinking check?**

Appending a regular tool is a break, so never do that. The Claude API's prefix check, which verifies that the conversation before a replayed `thinking` block is unchanged, reports it as `tool_set_changed`.

The safe route has two steps. First, append the tool definition with `defer_loading: true`; a deferred tool is safe while nothing references it. Second, announce it with a `tool_addition` block inside a `role: "system"` message appended to the conversation.

This depends on mid-conversation system messages, so the model has to accept them. Claude Sonnet 5 is an example of a model that accepts neither those messages nor `tool_addition`.